A junior engineer inherits a half-finished Android video feature and finds a folder of guidance files with no idea which to open first. The folder belongs to the `zoom-video-sdk-android` skill, part of the Zoom plugin in Anthropic's `knowledge-work-plugins` repository, and the skill's `SKILL.md` gives a numbered order under the heading "Start Here":

1. `android.md`
2. `concepts/lifecycle-workflow.md`
3. `concepts/architecture.md`
4. `examples/session-join-pattern.md`
5. `scenarios/high-level-scenarios.md`
6. `references/android-reference-map.md`
7. `references/environment-variables.md`
8. `references/versioning-and-compatibility.md`
9. `troubleshooting/common-issues.md`

He therefore begins with `android.md`, reads the two concept files, and then studies the example of joining a session and the high-level scenarios. The three reference files come next, covering the Android reference map, environment variables, and versioning and compatibility. Troubleshooting of common issues is the ninth and last item.